**My QuickBooks overdue payables came back as a negative number. How can a business owe less than nothing?**

According to Anthropic's cash-flow-snapshot skill, in the Small Business plugin, this can come from how QuickBooks builds its AP aging summary, the report that groups accounts payable into aging buckets. That summary nets vendor credits into its buckets, and as a result it can show a negative overdue figure. The skill treats this as one of the traps in QuickBooks summary fields. It directs Claude to read `shared/quickbooks-report-traps.md` before quoting a total from a QuickBooks summary object, and to total the rows or use the detail call to get the figure.